Extended thinking and adaptive thinking are two distinct mechanisms on Claude Platform. Extended thinking is the manual mode found on earlier Claude models, controlled through `budget_tokens`. Adaptive thinking hands the decision about how much to think to the model, and the effort parameter steers that amount. Claude Opus 4.7 uses adaptive thinking, as do Claude Fable 5.2, Claude Opus 5.6, Claude Sonnet 5.6, and Claude Haiku 5.5.